`low`, `medium`, `high`, `xhigh` and `max` are the effort levels of the Claude API, listed from lowest to highest. Effort sets how many tokens Claude spends on a response, and a level is chosen per request through `output_config`, as in `output_config={"effort": "medium"}` in the Python SDK. The levels on offer differ by model, and not every Claude model has `xhigh` and `max`.